App Attest is a Claude API authentication method for an iOS or macOS app. It sits among the methods for code that runs neither on the developer's own computer, where CLI sign-in with `ant auth login` applies, nor in CI or on a server with an identity provider, where Workload Identity Federation applies. A Developer API key is another method in that group. When Claude is accessed on a cloud platform, the developer uses that platform's own credentials instead.